The `file` kind covers attachments that the claude-api skill's full eval viewer (`build-report.mjs`) has no dedicated display for, such as docx or pptx. Anything other than `image`, `svg`, `html`, `pdf`, `json` or `text` is shown as a download chip. Size is handled by a further rule: attachment paths under about 2 MB are inlined into `report.html`, the eval report for the Claude app, and larger ones stay as download links.